**My script runs one Claude Agent SDK query, then a second one that sends `/compact`. When the first ends in an error, the second never starts. Why?**

A single-shot `query()` yields the error result and then throws in TypeScript, or raises in Python. Left unhandled, that exception stops your script before the follow-up. Wrap the first loop in `try`/`catch` (TypeScript) or `try`/`except` (Python):

```typescript
import { query } from "@anthropic-ai/claude-agent-sdk";

try {
  for await (const message of query({
    prompt: "Explain what this project does",
    options: { maxTurns: 2 }
  })) {
    if (message.type === "result" && message.subtype === "success") {
      console.log(message.result);
    }
  }
} catch (error) {
  console.error(`Session ended with an error: ${error}`);
}
```

With the error caught, the next query still runs, for example `/compact` on the same conversation with `options: { continue: true, maxTurns: 1 }`.